`resources` is an array in the body of `POST /v1/sessions` in Claude Managed Agents (beta `managed-agents-2026-04-01`, raw HTTP). An entry of type `github_repository` mounts a GitHub repository into the session. The mount is declared at session creation; the earlier `POST /v1/agents` call that defines the agent does not carry it.

```json
"resources": [
  {
    "type": "github_repository",
    "url": "https://github.com/owner/repo",
    "mount_path": "/workspace/repo",
    "authorization_token": "ghp_...",
    "checkout": { "type": "branch", "name": "feature-branch" }
  }
]
```

The same session request names an agent that already exists and an environment.